A consultant whose agent produces client reports and slide decks is deciding whether writing out grading criteria is worth the effort. He asks for measured evidence that it beats simply prompting the agent in a loop.

Anthropic reported figures for outcomes, the Claude Managed Agents feature in which an agent works toward a rubric and a separate grader evaluates the result, in its May 19, 2026 announcement. In Anthropic's testing, outcomes improved task success by up to 10 points over a standard prompting loop, and the largest gains came on the hardest problems. File generation, which is closest to the consultant's work, improved too: Anthropic's internal benchmarks showed +8.4% task success on docx and +10.1% on pptx. These are Anthropic's own test results, and the 10-point figure is an upper bound rather than an average.